**Status-line render sites for Claude Code mods**

Six render site names cover the status lines that a Claude Code mod can redraw. Each is used as the `component` filter on a `ui.render` hook, for example `{ component: 'Spinner' }`.

- `Spinner`: the line that animates while Claude works.
- `ToolProgress`: a running tool's live progress line.
- `TurnDuration`: the line that closes a turn.
- `InfoNotice`: status lines under the logo.
- `SessionMode`: the mode labels in the footer.
- `PromptHint`: the hint line under the prompt.